**Stakeholders want to see how many cases passed out of how many, but our hillclimb report prints an average with a ± sign. What controls that?**

The metric's `kind` does. Every entry in the `metrics` array of a `hillclimb/v2` `state.json` declares one of three kinds, and `report.html` formats the numbers to match:

- `"binary"` shows a percentage along with the count, as % (n/N).
- `"float"` shows mean±sd, the mean and standard deviation.
- `"judge"` is a float score that carries an `explanation` for each rep, meaning each repetition of a case.

Mean±sd is the float format. For a pass/fail check, declare the metric as binary and you get the percentage and count:

```json
{ "id": "passed", "kind": "binary" }
```